Owen is building a Rust command-line tool so that his operations team at a bike-rental company can set up, inspect and tidy away the agents they have rolled out. He has planned subcommands named `new`, `show`, `edit`, `ls` and `rm`, and wants to map each to a call.

Managed Agents deployments are handled in the Anthropic Rust SDK by the beta accessor `client.beta().deployments()`, with eight methods: `create`, `retrieve`, `update`, `list`, `archive`, `pause`, `run` and `unpause`.

- `new`: `create(DeploymentCreateParams)`, `POST /v1/deployments`
- `show`: `retrieve(DeploymentRetrieveParams)`, `GET /v1/deployments/{deployment_id}`
- `edit`: `update(DeploymentUpdateParams)`, `POST /v1/deployments/{deployment_id}`
- `ls`: `list(DeploymentListParams)`, `GET /v1/deployments`

The first three return `BetaManagedAgentsDeployment`; `list` returns `Page<BetaManagedAgentsDeployment>`. His `rm` subcommand has no match, because deployments have no `delete` method. The method available for retiring one is `archive`.